**Q: Since oncall-kit has our whole alert history, Claude just picks the paging thresholds for us, doesn't it?**

It suggests them, but a person decides. In the Interview phase of Anthropic's `oncall-setup` skill, each metric worth paging on needs three things: a threshold, a sustain window, and exemptions such as deploy windows and known-noisy periods. Claude is told to propose values drawn from alert history. The skill's own example reads: "this metric's alerts self-resolved under 4% in 11 of 12 cases — suggest paging at sustained >4%/10min". The human sets the final number, as required by rule 15 of the standing rules in the kit's `CLAUDE.md`.